A contractor named Dmitri has a working C# video client for a freight brokerage, built with WinForms. The client now wants the interface rebuilt in WPF, and Dmitri wonders whether the layer that connects C# to Zoom's native code must be rewritten too.

It can stay. The Zoom plugin's UI Integration Guide for Zoom Video SDK Windows says a WPF app uses the same C++/CLI wrapper as a WinForms app. That wrapper, `ZoomSDKManager`, sits between C# and the native C++ SDK, and the guide's WPF sample marks it as shared with WinForms.

The WPF app does need additional WPF-specific handling on the C# side. Frames arrive from the wrapper as `System.Drawing.Bitmap` and must be converted to `BitmapSource`, the type WPF displays. Updates to the window go through `Dispatcher` instead of `InvokeRequired`. Dmitri's work goes into the C# interop code and the window code.